One subscriber's token from a newsletter editor has leaked, and the backend must cut that access. With Sign in with Claude (beta), the app unlinks the user by POSTing the newest refresh token as `token` to the revocation endpoint, with `client_id` and client authentication. This Python example uses `httpx` and a client assertion:

```python
import os
from pathlib import Path

import httpx

assertion_file = Path(os.environ["CLIENT_ASSERTION_FILE"])

response = httpx.post(
    "https://auth.claude.com/v1/oauth/revoke",
    json={
        "token": os.environ["USER_REFRESH_TOKEN"],
        "client_id": "clid_01ABcDeFgHiJkLmNoPqRsTuV",
        "client_assertion_type": "urn:ietf:params:oauth:client-assertion-type:jwt-bearer",
        "client_assertion": assertion_file.read_text().strip(),
    },
    timeout=10,
)
if not response.is_success:
    try:
        error = response.json().get("error")
    except ValueError:
        error = None
    code = error if isinstance(error, str) else ""
    raise RuntimeError(f"Revoke failed: {response.status_code} {code}")

print(response.json()["revoked_connection_ids"])
```

On failure, the code reports only the status code and the `error` code, which keeps the response body out of logs. On success, it prints the ID of the connection that ended. The unlink can't be undone.